**An agent can see data that should be hidden**

If sensitive customer data is visible to a support agent during Zoom Cobrowse, the thing to inspect is the markup of the fields that are showing. Masking covers any field that has a particular class, named as a selector in the `piiMask` settings:

```javascript
piiMask: {
  maskType: "custom_input",
  maskCssSelectors: ".pii-mask"
}
```

For this problem, the Zoom plugin's co-browsing guide tells developers to confirm that the sensitive fields carry the `.pii-mask` class.